TopCounsel, The L Suite's plugin in the Claude marketplace, relies on a proprietary ranking algorithm for outside counsel. According to The L Suite, the algorithm is driven by these inputs:

- overall aggregated member sentiment
- the speaking engagements and content of each outside counsel
- evidence of expertise provided by outside counsel
- outside counsel interviews
- other internal datasets

The members in question belong to The L Suite's community of in-house counsel.